Three pieces of identifying information about an Anthropic service account (a named non-human identity in the caller's organization) can be read in Terraform: the account's ID, the slug identifier that an admin chose for it, and an optional description in free text. In that order, the attributes are `id`, `name` and `description`. All three are read-only strings on the Anthropic Terraform provider's `anthropic_service_account` data source.